**Connecting a lead agent's tool calls to real Python code**

Devon, a platform engineer, has written definitions that let a supervising agent ask to start, inspect and stop helpers. A definition only describes a tool, though, and he needs his own functions to run when Claude calls one.

The async subagents pattern in the Claude Cookbook recipe "Async multi-agent orchestration" (June 2026, Anthropic Python SDK with `asyncio`) makes that link through `extra_dispatch`, an argument of the recipe's `run_agent` function. It is a dictionary from tool name to async handler. The lead, meaning the agent that supervises the helpers, is given three entries:

```python
extra_dispatch={
    "create_subagents": _create,
    "get_status": _status,
    "kill_subagents": _kill,
},
```

Each handler takes the tool-call block and returns a string. `_create` starts helper tasks, `_kill` cancels them, and `_status` lists their states from the shared message hub:

```python
async def _status(block):
    return "\n".join(f"{n}: {s}" for n, s in hub.status.items() if n != "lead") or "(none)"
```